**Blocking every claude.ai connector at one URL**

Blocking all the claude.ai connectors that share a URL in Claude Code takes a denial of that exact URL. Denying one connector by its name is not enough from version 2.1.330 on, because a name entry then hides just the named connector and leaves the others at its URL alone. The setting whose name entries changed in this way is `deniedMcpServers`.